Programmatic tool calling and the tool search tool are two Claude API features that launched in beta on November 24, 2025. Programmatic tool calling lets Claude call tools from within code execution, reducing latency and token usage in multi-tool workflows. The tool search tool lets Claude dynamically discover tools in a large catalog and load them on demand. Neither has needed a beta header since February 17, 2026.